On Claude Platform, workspace geo is a choice made once, at the moment a workspace is created. It's the data residency setting for where the workspace's data is stored at rest and where endpoint processing, such as image transcoding and code execution, takes place. No edit is possible after creation. `"us"` is currently the only value offered. Workspace geo is independent of inference geo, which controls where the model itself runs and can differ from one request to the next.